**Finding `--register-ca` and `--skip-token` in an MCP tunnel deployment**

Someone reviewing the Docker Compose file of a Claude Enterprise MCP tunnel will meet `--register-ca`, `--skip-token` and `--transport=relay` in a single argument list. That list begins with `init` and also includes `--tunnel-id`, `--tunnel-domain`, `--output=dir:/data` and `--api-url=https://api.anthropic.com`. The image that receives these arguments is `tunnel-gateway`, the same one that the proxy uses, started here with `entrypoint: ["/setup"]`. Everything described belongs to the service named `setup`, which is assigned to `profiles: ["setup"]`.